A cosmetics brand sells in four Spanish-speaking countries, and its marketing lead worries that one chat assistant will miss the slang of Santiago or misread how shoppers in Bogotá phrase a question. She asks whether each market needs its own system.

Vambe, a Chilean startup that automates sales conversations, dealt with this across Latin America. Its Claude Platform case study notes that Spanish varies significantly between Mexico, Colombia, Argentina and Chile, with different slang and different ways of asking the same question. According to the case study, Claude maintained conversation quality across those regions without requiring separate models or extensive fine-tuning (further training on specific data). Sonnet 3.5 and Claude Opus 4.5 are the versions it names as used at Vambe. The finding reflects Vambe's experience on its own platform.